**Unregistered use cases, vendor training rights and unattended decisions**

A vendor's AI terms may allow it to train on the inputs a product sends. A system may make automated decisions with no human-in-the-loop design even though one may be required. A team may also ship an AI use case that was never entered in the AI registry. Each of these is a common finding recorded under AI governance, the final category of the Eight-Category Launch Review Framework that Anthropic's Product Counsel plugin (product-legal) uses by default.